On a slow office network, Marta sees Claude Code give up on its first try before any reply has started. She wants it to be patient for five minutes.

The environment variable `CLAUDE_STREAM_FIRST_BYTE_TIMEOUT_MS` controls how long the first attempt of a streaming request waits for response headers, once it is set to 1 or more:

```bash
export CLAUDE_STREAM_FIRST_BYTE_TIMEOUT_MS=300000
```

Claude Code clamps the value to between 10 seconds and 30 minutes, then adds one second for every 32KB of request body. The wait still cannot exceed one second less than a positive `API_TIMEOUT_MS`, the request timeout.

If Marta's session runs through a Claude apps gateway, this first-byte deadline runs only when the variable is `1` or more. Before v2.1.307, Claude Code ignored the variable in such sessions.